**The skill object returned by `client.skills.create`**

The object that `client.skills.create` returns in the Anthropic Python SDK describes the custom skill (a package of instructions and files for Claude) that was just uploaded. The Claude Cookbook custom Skills tutorial, published October 15, 2025, reads five fields from it: `id`, `display_name`, `latest_version_id`, `created_at` and `source`. Of these, `skill.id` is the value later passed as `skill_id` when the skill is used in a message request.

```python
skill = client.skills.create(display_name=display_name, files=files_from_dir(skill_path))
result = {
    "skill_id": skill.id,
    "display_name": skill.display_name,
    "latest_version_id": skill.latest_version_id,
    "created_at": skill.created_at,
    "source": skill.source,
}
```